Nathan Baschez and the Lex team were focused on refining the user experience as their writing platform evolved, Anthropic's case study said. They were creating an interface for writers to compare versions, collaborate with AI and navigate complex writing projects. Baschez described the split in responsibilities this way: "We're focused on improving our application layer, while Anthropic is focused on developing even better models for us to use."